HyperFrames, HeyGen's video connector for Claude, works on footage that the user supplies. According to HeyGen's listing in the Claude marketplace, the user brings the footage and lets agents cut and trim it. The agents can also add motion effects, animated titles, hooks and transitions to the video.